A subtitle clean-up tool for a video studio was written in C# against Claude Opus 4.8, with no reasoning settings in the request. The developer points it at Claude Opus 5 and finds that the model now thinks before answering, although the code is otherwise unchanged.

The meaning of an absent setting differs between these models. On Opus 4.8 and Opus 4.7, leaving `Thinking` out of `MessageCreateParams` in the Anthropic C# SDK means no thinking. Claude Opus 5 has thinking on by default: omitting `Thinking` runs adaptive thinking, where the model decides when and how much to think, exactly as if `ThinkingConfigAdaptive` had been sent. If the developer welcomes that, no edit is needed. To switch thinking off on Claude Opus 5, the request sends `ThinkingConfigDisabled`, which is accepted only at effort `high` or lower.